**What `anthropic-workspace-id` contains**

The value of `anthropic-workspace-id` is a workspace ID beginning with the prefix `wrkspc_`. The Claude API sends it as a response header, and it names the workspace that the request's credential resolved to, whether that credential was an API key or an access token. The organization's default workspace is covered too. The header was introduced on August 11, 2026.